**Q:** I thought Claude Science always double-checks every analysis by itself. Since I started using it in Claude, I'm not seeing any review happen. Is something broken?

**A:** What you describe matches the default. In Claude Science (beta) in Claude, the feature that checks Claude's work is called the Reviewer, and by default it runs on demand rather than automatically. That default helps you manage your usage, since you choose when Claude checks its work.

If you would like reviews to happen without asking, turn on auto-review when you want it. On Team and Enterprise, your admin may need to turn on some Claude Science features, and some aren't available to every organization.